**"Multi-agent teams under latency pressure and budgets" (Claude Cookbook, September 2026)**

"Multi-agent teams under latency pressure and budgets" is a Claude Cookbook recipe by Eric Loreaux, listed under Agent Patterns and Tools. It supplies starter code for an agent team made of one lead and its helpers, all of which share a wall-clock. The recipe shows two ways to make time matter to the agents: a time-matters sentence, or a latency budget placed on the clock line.